# Questions and answers: matching a need to a Claude API feature

**Can I try the Claude API without writing code?**
Yes. The Claude Console includes a playground, found at `platform.claude.com/playground`, for trying the API in your browser. To use the API itself you need a Claude Console account plus a way to authenticate.

**How do I learn a message's token count before I send it?**
Call `POST /v1/messages/count_tokens`. This is the Token Counting API, and its purpose is to let you manage costs and rate limits by counting first.

**I have a very large number of Messages requests. Is there a cheaper way to run them?**
The Message Batches API handles large volumes at a 50 percent cost reduction. Processing is asynchronous, and the endpoint is `POST /v1/messages/batches`.

**Where do custom agent skills get created?**
In the Skills API, whose endpoints are `POST /v1/skills` and `GET /v1/skills`. It both creates and manages them.

**Which APIs are in beta?**
Three that serve agents. The Agents API (`POST /v1/agents`, `GET /v1/agents`) defines reusable, versioned agent configurations for Claude Managed Agents. The Sessions API (`POST /v1/sessions`, `GET /v1/sessions/{id}/events/stream`) runs stateful agent sessions in managed cloud sandboxes. The Environments API (`POST /v1/environments`, `GET /v1/environments`) configures the sandbox templates for those sessions.